**Container size and bandwidth needed for each Zoom Web SDK resolution**

A 1920 × 1080 container and 2.5-3.0 Mbps of bandwidth are what 1080p video requires in Zoom Web SDKs. One step down, 720p takes 1.2-1.5 Mbps and a container of 1280 × 720, or 720 × 411 when gallery view is used. At the low end, 600 kbps and a 480 × 270 container are the requirement for 360p. These minimums are the resolution thresholds given in the HD Video Resolution guide of the partner-built Zoom plugin, found in Anthropic's knowledge-work-plugins repository.